Drum samples and synthesizer presets for a music production plug-in are stored with Git LFS, the extension for large files, and the team clones over SSH out of habit. They would like an agent to update the presets, tag version 4 and tidy up old branches.

Most of that plan falls outside what self-hosted Claude Managed Agents supports. Agents can't use SSH or Git LFS, they can't push tags, and they can't delete branches. The repository is attached to a session by its HTTPS URL, so the SSH address that the team normally copies is the wrong one to supply.

An agent can still read the plug-in's code and push changes to a branch that the server's settings allow, while tagging and branch cleanup stay with the team. Before attaching the repository, they should check it against the Git settings and limits for self-hosted Claude Managed Agents.